The plus button in Claude for PowerPoint, the add-in that puts Claude inside a PowerPoint deck, uploads reference files. A research report, a data export and an internal analysis are all examples of what a user can add with it. After the upload, Claude picks out the relevant information from the file and places it in properly formatted slides.